**Q: Bug? `claude_code_security_scan_project_updated` event, action "created", no `access_via`.**

That is expected. On the `claude_code_security_scan_project_updated` activity returned by the Compliance API endpoint `GET /v1/compliance/activities`, `access_via` describes the relationship that authorized the actor to change a Claude Code Security scan project, such as being its owner or an added member. The field is absent when no project relationship was involved, which covers the project's creation and automated changes. Your event records a creation, so it has no value to report.

Age is the other reason it can be missing: events recorded before `access_via` was introduced omit it too. A missing value therefore doesn't prove that a change was automated, since an older event from a person's change looks the same.